Adding a task to Zoho Projects from Claude uses `createTask`, and changing an existing one uses `updateTask`. Looking tasks up uses one of three tools: `getTasksByPortal` for a portal's tasks, `getTasksByProject` for a project's tasks, and `getTaskDetails` for the details of a task. All five are the task tools supplied by the Zoho Projects plugin, listed in the Claude marketplace as "Zoho Projects MCP for Task & Project Automation".